**Q: We installed our Claude Enterprise MCP tunnel with a setup token, so everything certificate-related renews automatically and I can ignore expiry dates. Correct?**

Only partly. With a setup token, the tunnel stack's setup component issues and renews the server certificate. The certificate authority (CA) is a separate matter: you replace the CA in time for its expiry deadline, even though the setup component created it.

This responsibility is the same under all three certificate options: setup token, your own CA, and your own server certificate. The options change who creates the CA, where its key is, and who renews the server certificate. None of them takes CA replacement off your list, so track the CA's expiry date.